**Decision guide: which systems to connect to the Finance & Accounting plugin**

Anthropic's Finance & Accounting plugin is installed by running `claude plugin marketplace add anthropics/knowledge-work-plugins` and then `claude plugin install finance@knowledge-work-plugins`. The next decision is where its data comes from. The plugin's README says it works best when linked to financial data sources through MCP (Model Context Protocol) servers, which are added under `mcpServers` in the `.mcp.json` file in the plugin directory.

Choose connections by the data you need.

- **If you need trial balances, subledger data or journal entries,** connect an ERP (enterprise resource planning) system. NetSuite and SAP are the README's examples, and the category is `erp-accounting`.
- **If you need to query financial data, run variance analysis or pull historical comparisons,** connect a data warehouse such as Snowflake or BigQuery (`data-warehouse`).
- **If you need workpapers, reconciliation templates or financial model updates,** connect spreadsheet tools such as Google Sheets or Excel (`spreadsheets`).
- **If you need dashboards, KPIs and trend data to explain variances,** connect a business intelligence platform such as Tableau or Looker (`analytics-bi`).

Those four category names appear in the `recommendedCategories` field, which lists seven in total. The other three are `documents` for storing policies, memos and support, `email` for sending reports and requesting approvals, and `chat` for close status updates and questions.

Automatic retrieval of financial data comes from connecting the ERP and data warehouse servers. Without those servers, the plugin can still analyze data that you paste in or files that you upload.